**Attribution rule, please: project tag or chat tag, which one gets the usage?**

It depends on where the usage happened. In a Usage and Cost Analytics API report that includes chat and session tags (beta, for eligible Claude Enterprise organizations), usage inside a claude.ai project counts toward that project's tag value. Usage outside any project counts toward the value set on its own chat or session, whether that is a chat, a Claude Code session or a Cowork session.

With a `cost_code` tag, for instance, work in a project lands under the project's code, while a standalone Claude Code session lands under the code a member put on that session.